**API rejection caused by tabs in a browser state report**

Duplicate tab IDs can pass through the beta browser toolset in Anthropic's Python or TypeScript SDK and then be refused by the Claude API. The same can happen with a tab count that breaks the API's rules, or a report that violates the rule that one tab is active. The SDK skips the first two checks and doesn't always make the third. Look at what your code returns as the state report, through `_browser_state` (Python) or `browserState` (TypeScript).